**Questions and answers: validation, testing and POST requests in the Anthropic TypeScript SDK's organization methods**

*Which methods check something instead of storing it under a create or update name?*
Plugin marketplaces have two validation methods, and telemetry destinations have a test method. All three send POST requests, and `{ ...params }` below is the request's parameter object.

```ts
await client.organization.pluginMarketplaces.validateArchive({ ...params });
await client.organization.pluginMarketplaces.validateRepository({ ...params });
await client.organization.telemetryDestinations.test(destinationID);
```

*What do the two validation calls return?*
They share one result type, `PluginMarketplaceValidationReport`. The endpoints differ: /v1/organizations/plugin_marketplaces/validate_archive for `validateArchive` and /v1/organizations/plugin_marketplaces/validate_repository for `validateRepository`. Neither path contains a marketplace ID.

*What does the test call need?*
Its one argument is the destination ID. It posts to /v1/organizations/telemetry_destinations/{destination_id}/test and returns a `TelemetryDestinationTestResponse`.

*How is a telemetry destination made in the first place?*
`client.organization.telemetryDestinations.create({ ...params })` posts to /v1/organizations/telemetry_destinations and returns a `TelemetryDestination`.

*Does updating a destination use PATCH or PUT?*
It uses POST. `client.organization.telemetryDestinations.update(destinationID, { ...params })` targets /v1/organizations/telemetry_destinations/{destination_id} and returns a `TelemetryDestination`.

*How is a single destination read?*
`client.organization.telemetryDestinations.retrieve(destinationID)` sends GET to /v1/organizations/telemetry_destinations/{destination_id}. Like `test`, it takes the ID alone, and like `create` and `update`, it returns a `TelemetryDestination`.